Luis, a logistics planner trying Anthropic's StockPilot workshop (repository anthropics/cwc-workshops), sees a 7-day delivery time listed for an order bound for Reno. He wonders whether the destination should change that estimate.

It should. The workshop's `supplier-selection` skill includes guidance for each of its simulated warehouses:

- WH-WEST (Reno): most suppliers ship from east-coast distribution centers, so add +2 days to the catalog lead time as a rule of thumb, unless a supplier note says otherwise.
- WH-EAST (Carlisle): its two-shift receiving dock makes it the best destination for an expedited purchase order that needs same-day inbound scheduling.
- WH-CENTRAL (Kansas City): this overflow and transfer hub is almost always the origin of an inter-warehouse transfer.

Under the rule of thumb, Luis's 7 days become 9. He should read the supplier's note first, because a note that says otherwise takes precedence.